Ben handles IT for a landscaping company. A crew lead reports that the Claude app on his work phone tells him to update whenever he tries to start a spoken conversation, and he can't do it himself.

Claude's voice mode needs a recent version of the mobile app, so the fix is to update and try again. Claude for iOS requires iOS 18 or later, and Claude for Android requires Android 8.0 or later, which gives Ben something to check on each phone. Because the company manages the app, the update falls to its IT team, meaning Ben. The wording on screen can vary, too: a different error may appear in CarPlay or on a very old version of the app.